**We used `group_by[]=account_id` to see which people were consuming tokens. What's the replacement in the Usage and Cost Analytics API?**

Group by actor, meaning the identity that made the request. In the beta Analytics API, `group_by[]=actor` or `group_by[]=actor_type` takes over from both `group_by[]=account_id` and `group_by[]=service_account_id`. Read the ID from `actor.user_id` for a user or `actor.service_account_id` for a service account. Filtering merges the same way: `actor_ids[]` replaces `account_ids[]` and `service_account_ids[]`, and it accepts the same tagged IDs you sent to the legacy Usage and Cost API. A Python SDK example that ranks actors by request count:

```python
import anthropic

client = anthropic.Anthropic()

rows = client.beta.organization.analytics.usage.list(
    starting_at="2026-09-01T00:00:00Z",
    ending_at="2026-10-01T00:00:00Z",
    group_by=["actor"],
    order_by="requests",
    limit=25,
)

for row in rows:
    print(f"{row.group.actor}: {row.usage.requests}")
```